Kenji, a backend engineer, switches Claude Code into plan mode to sketch a database migration before any code changes. A shell command that had run silently an hour earlier now asks for approval, and he had not touched his sandbox settings.

The permission mode explains the difference. Kenji uses Bash sandboxing, in which the operating system limits where Claude's shell commands can write and which network hosts they can reach, and he has auto-allow on. Auto-allow means Claude Code approves most sandboxed Bash commands without prompting. Commands run in plan mode or in auto mode are listed exceptions: Claude Code can still ask about or block them while auto-allow is on. When prompts reappear after a mode change, he can check whether the session is in plan mode or auto mode before suspecting the sandbox.